Twelve lines per step and one line of context around each change are the limits on the diffs in one Claude Code review plugin. They exist because Claude Code's Write tool can replace an entire file in a single call. A step here means one recorded edit displayed in the plugin's pane. The plugin that applies these limits is the Replay Theater mod from the anthropics/claude-code-playground repository.